**Q: The string `efs_edc_20261119` shows up in two places in code I inherited. Copy-paste slip, or intended?**

It's intended. `efs_edc_20261119` is the Enterprise Frontier Safeguards (EFS) policy name, and platform onboarding on Amazon Bedrock uses it twice. In the Anthropic Python SDK, it is first the `policy` argument that fetches the newest eligibility list:

```python
page = client.beta.user_profiles.eligibility_lists.list(
    policy="efs_edc_20261119",
    limit=1,
)
```

It then serves as the key in `policy_attestations` when you create the end customer's user profile:

```python
profile = client.beta.user_profiles.create(
    name="Example Co",
    policy_attestations={
        "efs_edc_20261119": {
            "type": "list",
            "eligibility_list_id": "elst_011CZkZEw1jJdr7oATSiWoB2",
        },
    },
    betas=["platform-efs-attestation-2026-11-05"],
)
```

The two beta calls are connected: the list ID from the first, which starts with `elst_`, is the value of `eligibility_list_id` in the second.